**Adding slide layouts to a `pptxgenjs` deck**

A deck generated with `pptxgenjs` has a single slide master that the script cannot change; what a script can add is layouts beneath it, at one `slideLayoutN.xml` per call. Anthropic's `pptx` skill (anthropics/skills on GitHub) instructs Claude to use the word layouts for them in conversation with the user. The method that makes them has a name suggesting a master instead: `defineSlideMaster()`.